**What goes in `source` when I want to hand Claude pre-split pieces of a document to cite?**

That format is called a custom content document, one of the document types supported by citations in the Claude Messages API. Inside the `document` block, set the `source` object's `type` to `content`, then supply a `content` field containing a list of content blocks. Shown as a Python dictionary:

```python
{
    "type": "document",
    "source": {
        "type": "content",
        "content": [
            {"type": "text", "text": "First chunk"},
            {"type": "text", "text": "Second chunk"},
        ],
    },
    "citations": {"enabled": True},
}
```

The word `content` appears twice with different jobs: once as the value of `type`, and once as the key holding your blocks. An inline plain text document looks different, with `"type": "text"`, a `media_type` and a `data` string.